**Q: Claude API, adding a member to an RBAC group: where do the group ID and user ID go? Both in the body?**

They go in different places. For Add RBAC Group Member, the group's ID is the path parameter `rbac_group_id`, a string that sits in the URL. The ID of the User you are adding is the body parameter `user_id`, also a string.

```
POST /v1/organizations/rbac_groups/{rbac_group_id}/members
```

```json
{"user_id": "user_01WxYzAbCdEfGhJkMnPqRsTu"}
```

So the URL says which group, and the body says which person. The endpoint is part of the RBAC Groups API, which is limited to Claude Enterprise organizations, and it can't change membership of groups that an identity provider provisioned (source type `"scim"`).